**Changing direction without losing context**

You may need Claude to switch course partway through a task while holding on to what it has already worked out, and you may want teammates to see the edit before it takes effect. Both come from one reply in the running Slack thread:

```text
Change of plan: target the staging config instead, and post the diff here before applying anything.
```

Staying in the thread preserves the session's knowledge, and asking for the diff creates a review step. This is the Claude Tag pattern for an in-thread redirect.